**Support reply: "Which Claude model do I need for web fetch on Azure-hosted Foundry?"**

> We have a Microsoft Foundry deployment hosted on Azure and heard that web fetch is limited there. Should we switch models? Would Managed Agents get us around the limit?

Keep the model you have. Web fetch, the tool that lets Claude retrieve webpages and PDF documents, is available to all models through the Messages API on Azure-hosted Foundry deployments. The restriction you heard about applies to the tool's version. The one supported `type` is `web_fetch_20250910`:

```json
{
  "type": "web_fetch_20250910",
  "name": "web_fetch",
  "max_uses": 5
}
```

Put that object in the request's `tools` list, and it is valid with whichever model you deployed.

Three features belong to later versions and are therefore out of reach on Azure hosting:

1. **Dynamic filtering**, in which Claude writes and runs code to keep only the relevant part of a fetched document (`web_fetch_20260209` onward).
2. **Cache bypass**, offered by `web_fetch_20260309`.
3. **Response inclusion**, a control for agentic workflows that `web_fetch_20260318` adds.

A different model unlocks none of these. Dynamic filtering is available with Claude 4.6 and later models and Claude Mythos Preview, yet a qualifying model such as `claude-opus-5-6` still lacks it on an Azure-hosted deployment, because the versions that carry it are not supported there. Foundry deployments hosted on Anthropic do support all versions.

On your second question, Microsoft Foundry lists web fetch only for the Messages API. The platforms where Managed Agents can use web fetch, with all models, are the Claude API, Claude Platform on AWS and Claude Models on Google Cloud (Anthropic managed).